**Can I divide the $432.31 behind Anthropic's WideSearch cost-concentration chart by 200 problems to get a cost per problem?**

No, because that total belongs to a different run. The 200-problem WideSearch run took place August 1 to 2, 2026. The cost-concentration chart in "Optimizing for cost and intelligence" comes from a separate run on August 3 to 4, 2026, with 20 problems and 3 runs per problem, costed from per-request billing records. The $432.31 USD total covers all 60 of those runs, but the chart includes only 59. The sixtieth run was billed $10.91 USD and had no cost recorded with its result, so Anthropic left it out.